`instructions` can carry the prompt below when a Claude Messages API request combines `tools` with threshold compaction (beta), the automatic summarizing of older context at a token trigger. Its last sentence keeps the model from calling a tool during summarization, which would leave a `compaction` block with `content: null`. Message threads don't accept `instructions`, so the prompt is unusable with them.

```text
Summarize the transcript inside <summary></summary> tags. Include relevant information in the summary for continuing the task in the next context window. Do not call any tools while writing this summary; respond with text only.
```